**A cleanup script and a workspace nobody created**

To tidy a fintech dashboard company's Claude Platform organization, an engineer drafts a script that archives every workspace missing from the team's own inventory spreadsheet. One entry in the dry run is named **Claude Code**, and no one remembers making it.

Anthropic creates that workspace automatically when a member first signs in to Claude Code with a Claude Console account, and it adds each later member the same way. Claude Code mints a per-user API key there at sign-in. The script should skip it. Once the Claude Code workspace is archived, members of the organization can no longer sign in to Claude Code through Console billing, and this affects the whole organization. Archiving a workspace can't be undone, whether it is done by script or with **Archive workspace** in the Console's **More actions** menu.